**I'm reviewing a Cowork transcript from the Compliance API and want to see Claude's reasoning, plus the list of tools it had available. Would the cloud session endpoints give me those if the local ones don't?**

Switching endpoint families won't help. Compliance API session transcripts leave out thinking blocks and tool definitions in every case. That holds for local sessions, which run on users' machines, and for remote sessions, which run in the cloud.

Tool use itself is still visible. Both kinds of transcript carry user prompts, the assistant's text responses, and tool calls with their results. You can see a `tool_use` input and the text of its `tool_result`, each truncated to 10,000 bytes by default, but you cannot see the definition of that tool or the thinking that came before the call.